Drivers ask a road-trip app what a journey's fuel will cost and want only the total. The app, running Claude Sonnet 5.6 on the Messages API, sends the driver's question and then appends a `role: "system"` entry holding the fuel price and the car's consumption. Some totals come back wrong.

The appended entry is a mid-conversation system message, and its position can affect calculations on Claude Sonnet 5.6. When a question asks for only a calculation's result, a system message with instructions or reference text right after it can lead to a wrong answer. The remedy is to put that text before the question, inside the same user message:

```json
{
  "role": "user",
  "content": "Fuel costs 1.80 per litre. The car uses 6.5 litres per 100 km.\n\nWhat does fuel cost for 430 km? Give only the total."
}
```